**Q: Got a `backgroundOutputPath` from `claude mcp serve`. How do I see the output so far?**

`backgroundOutputPath` (Claude Code v2.1.295 or later) holds the path of the file where a background Bash or PowerShell command's output goes. Your MCP client has two ways to read it: open the file at that path directly, or call the server's `Read` tool and pass the path as `file_path`.

Watch out with long output. When `file_path` is the only argument, `Read` returns just the first page, or fails if the file exceeds the size limit. Passing `offset` and `limit` along with `file_path` works at any file size, so use those once the file grows.